Anthropic's "The AI-native SDLC playbook" says the AI-native process has to fit around legacy systems. Its examples are work items in Jira, requirements in a tool with regulatory traceability built in, designs in Figma, and change approvals with a change board. Such systems are hard to displace because auditors and regulators already accept them and other teams depend on them. The playbook advises naming one system as the source of truth for every artifact the process produces, with everything else holding a copy or a link. The choice can differ per artifact.